**The `/api/copilotkit/info` endpoint in the copilot-kit-ag-ui demo**

`GET /api/copilotkit/info` lists the agents registered with the server of the copilot-kit-ag-ui demo, the Claude Managed Agents finance assistant in Anthropic's claude-quickstarts repository. The response confirms the agent id and class registration, and it does so without making an Anthropic API call. On a server started with stub IDs and `PORT=8799`, the demo's `verify` skill probes it as:

```
GET :8799/api/copilotkit/info
```